Three features of a language-learning app need search by meaning: an instant phrase lookup that fires as the learner types, a weekly teacher report where finding the right lesson matters most, and an everyday Q&A tutor on Claude. The developer planned to use one model for all three and is unsure which.

Embeddings, vectors that represent text so that similarity can be measured, come from a third party, since Anthropic does not offer its own embedding model. Voyage AI by MongoDB recommends three general-purpose models:

- `voyage-4-lite` has the lowest latency and cost, which suits the instant lookup.
- `voyage-4-large` gives the best quality, which suits the teacher report.
- `voyage-4` offers balanced performance, which suits the tutor.

With the `voyageai` Python package, the choice is the `model` argument:

```python
import voyageai

vo = voyageai.Client()
result = vo.embed(["ordering coffee"], model="voyage-4-lite", input_type="query")
```